**Where a California Claude order is sent**

A local agency in California finishing an order for Anthropic's Claude sends its paperwork by email to CDTStatewides@state.ca.gov, whereas a state entity uses the OSTP Intake portal. Either way, the recipient is the California Department of Technology, whose Statewide IT Shared Services (SITeS) program covers the purchase. The document being delivered is the completed Statewide Telecommunications/IT Order Request, called Form 20A.